**Service Authentication for AI Agents: Three Tiers of Proof**

An AI agent with an identity still has to prove that identity each time it reaches a database, an API or another service. Anthropic's guide "Zero Trust for AI agents" describes how to do this at three capability tiers, called Foundation, Enterprise and Advanced, each building on the one before.

At Foundation, the minimum viable level, agents authenticate with short-lived tokens issued by an identity provider. The guide calls for OAuth 2.0 or similar token-based authentication, token expiration measured in minutes, and refresh that happens automatically without human intervention. Credentials are never embedded in code or configuration files.

Enterprise adds mutual TLS with certificate pinning. Mutual TLS means that both the client's and the server's certificates are validated. Pinning the expected certificates is meant to prevent man-in-the-middle attacks, and the guide pairs it with certificate transparency monitoring.

Advanced moves to hardware-bound credentials with attested issuance. Authentication material is tied to hardware identity so that credentials cannot be exfiltrated from a compromised host. Every service-to-service call is rooted in attested hardware, and this includes calls between production services.

One common practice falls below all three tiers. An organization running API keys with rotation policies should, according to the guide, treat that arrangement as a known gap rather than a legitimate Foundation posture. Its reasoning is that "rotating a credential that can be grepped out of a lockfile" does not meaningfully raise the cost to an AI-assisted attacker. The recommended order of work is to move to short-lived tokens first and then bind credentials to hardware wherever possible.